**Example: `sandbox.filesystem.disabled` with `network.allowedDomains`**

`sandbox.filesystem.disabled` can be combined with `network.allowedDomains` in a Claude Code settings.json file. In the configuration below, the first key leaves the filesystem open while network isolation stays on, and the second pre-allows GitHub and npm. Sandboxed commands can then write anywhere you can, so use it only for workloads you trust. The `disabled` key has user or managed scope.

```json
{
  "sandbox": {
    "enabled": true,
    "filesystem": {
      "disabled": true
    },
    "network": {
      "allowedDomains": ["github.com", "*.npmjs.org"]
    }
  }
}
```